Rock-sample scans at a university geology lab run quietly for long stretches. The lab's script treats a cleanly closed event stream as "job finished" and exits, discarding its in-memory list of scans.

A clean close doesn't mean the work is done. In a Claude Managed Agents session (beta, header `managed-agents-2026-04-01`) with async tools, which let the agent continue while calls run, the server can end the stream with no error after several minutes without an event. Streams can also drop.

The script needs to be ready to reconnect, using storage that outlives the client process. Two records matter: each call's ID, written before the scan starts, and each result, written before the `user.custom_tool_result` event is sent. After reconnecting, the script also answers any calls that the agent made while it was away.